# How to write the `listen` block and start the Claude apps gateway

These steps take a new `gateway.yaml` for the Claude apps gateway from an outline to a running process.

**1. Lay out the mandatory sections.** The file needs `listen`, `oidc`, `session`, `store` and `upstreams`. Skip any other section for now, since an omitted optional section falls back to its defaults.

**2. Choose the bind address and port.** Without explicit values, `host` is `0.0.0.0` and `port` is `8080`.

**3. Set `public_url`.** Give it the `https://` origin that is visible from outside. The gateway builds the identity provider's `redirect_uri` and the discovery metadata from this value. It is mandatory unless `host` is a loopback address, so a gateway on the default `0.0.0.0` fails to boot without it. The gateway won't work out its own origin from `X-Forwarded-*` headers, because clients can spoof them. Enabling telemetry also requires `public_url`.

**4. Add certificates if the gateway terminates TLS itself.** `tls.cert` and `tls.key` are optional and take paths to PEM files.

```yaml
listen:
  host: 0.0.0.0
  port: 8080
  public_url: https://gateway.example.com
  tls:
    cert: /etc/gateway/tls/cert.pem
    key: /etc/gateway/tls/key.pem
```

**5. Keep secrets out of the file.** As you fill in the other four required sections, don't type values such as `client_secret`, `jwt_secret` or `postgres_url` in directly. Write `${VAR}` to reference an environment variable or `${file:/path}` to reference a file, and the gateway resolves the reference at boot.

**6. Start the gateway.**

```bash
claude gateway --config /path/to/gateway.yaml
```

The configuration is read a single time, at startup. A gateway that is already running doesn't see later edits to the file.